**One-liner from the terminal to Claude on Bedrock**

*Short message in a team channel:* `ant` CLI, Amazon Bedrock, global endpoint. How do I set the region? Is there a routing flag?

The AWS region comes from an environment variable, `ANTHROPIC_BEDROCK_REGION`, and the routing comes from the model name: a `global.` prefix selects Bedrock's global endpoint. Together they look like this:

```bash
ANTHROPIC_BEDROCK_REGION=us-west-2 ant messages create \
  --model global.anthropic.claude-opus-5-6 \
  --max-tokens 1024 \
  --message '{role: user, content: "Hello, world"}'
```

The `--message` value carries the role and content of the user turn, and `--max-tokens` limits the reply. If you swap in another model, check its API version needs first: on Bedrock, models numbered 4.6 or lower don't support API version `2026-10-21` and need an earlier one.